Starting values for effort on Claude Sonnet 5.5, the main control over how much the model thinks, vary by workload:

| Workload | Start at |
|---|---|
| Well-specified agentic coding and multistep tool use | `medium` |
| Harder or longer agentic tasks | `high` |
| Chat and other latency-sensitive work | `medium` or `low` |
| Anything else | `high`, the Claude API default |

Latency-sensitive work starts lower because higher effort lengthens the wait before the reply begins. Each value is a first setting, and effort can go up if quality needs it.